Switching off a single tool of a remote Model Context Protocol (MCP) server takes one boolean. With the beta MCP connector in the Claude Messages API, tools start out on, so this `mcp_toolset` leaves everything available except `share_calendar_publicly`:

```json
{
  "type": "mcp_toolset",
  "mcp_server_name": "google-calendar-mcp",
  "configs": {"share_calendar_publicly": {"enabled": false}}
}
```

Placing the same value in `default_config` instead of `configs` would apply it to all tools in the set. The option doing the work is `enabled`, whose value is `true` unless set otherwise.